A Claude skill included in every team plugin at Cyera carries the company's shared context on how to interpret its data, such as what "monthly active users" or "ARR" mean. Steve Klementowski, Cyera's VP of AI, said the skill fires and loads that context before anyone queries Snowflake. He added a caveat about Claude Cowork, the tool Cyera's non-R&D staff use: "We haven't quite cracked context management in Cowork yet, but it seems to be working pretty well."